A vintage clothing seller wants Claude to help describe a jacket for a listing. He grabs the 200x200 pixel thumbnail from his shop page because it is the quickest picture to find.

The original photo is the better upload. For best results with images in Claude, the recommended size is 1000x1000 pixels or larger, and small or low-resolution pictures should be avoided where possible. His thumbnail falls well short of that, so he should find the full-size photo of the jacket and attach it.

There is also an upper bound: images uploaded to a Claude chat can measure up to 8000x8000 pixels. A photo of 3000x3000 pixels, for example, meets the recommendation and stays within the limit.